**Reference: three Airtree Skills and the thinking behind them**

Airtree is a venture capital firm with $2 billion in funds under management. It backs founders in Australia and New Zealand, and Canva, Airwallex and Linktree are among its 130+ portfolio companies. Staff create Skills in Claude Cowork to automate routine tasks. The entries below follow Partner Jackie Vullinghs's descriptions to Anthropic.

**Company research Skill.** The firm meets thousands of companies every year. This Skill lets an investor skip the introductions and go deep in the very first founder conversation. Vullinghs offered it as the clearest example of a broader point, that Cowork left unchanged what Airtree does while changing what it can do with the time returned.

**Company-specific insights Skill.** This Skill sits alongside the board meeting preparation Skill. For a given company, it adds business model context, key financial metrics, the competitor set and recurring watch items.

**Board Summary Skill.** It compares the notes from a board meeting with the prep documents to find covered and outstanding items. One key output is a Slack summary of roughly 250 words, sent to a channel when the user says "Send." The other is a detailed meeting record, which acts like an analyst agent: it updates the board prep with what was learned and saves it to the relevant Google Drive folder.

**Where new Skills come from.** What surprised Vullinghs was that the team self-organized to build new Skills and workflows rather than waiting to be shown what was possible.

**Where Vullinghs drew the line.** Cowork's greatest impact came on routine tasks with a narrow, explicit scope, such as meeting preparation. Judgment, conviction and founder relationships will always be human, Vullinghs said, and AI protects time and space for judgment instead of replacing it.